A tenant administrator or organization owner who wants members to have a new skill, plugin or connector in Claude for Government does that work in the admin portal, on the page at **Settings > Config**. What is being added decides the card. A connection to an outside service belongs on the card named **Connectors**. A skill has no separate card in this workflow: it is added, as plugins are, on the card named **Plugins**.